**Q: I manage a group of developers, and I've always assumed Claude Code was only for people on Pro or Max. We're on a Team plan. Are we shut out?**

You aren't. Claude Code, which lets you use Claude in your terminal to write, review, and ship code, can be used with a Team plan. The same is true of an Enterprise plan. Pro, Max, and Ultra plans work with Claude Code as well, but they are not the only ones that do. For guidance that matches your plan, look in the Claude Help Center for "Use Claude Code with your Team or Enterprise plan," which addresses those two plans together.